"Designing multi-agent systems: when to split, when to sandbox, what to ship" is a Code with Claude session listed on claude.com. Its description presents a product that builds documentation sites. A user supplies one of two inputs, either by connecting a GitHub repo or by pasting a URL, and receives a fully branded documentation site that Claude generates. The session uses this product as its example of a multi-agent architecture.